A row labeled "Private project" in a Claude Enterprise spend report does not always mean an ordinary private project whose name is hidden. The same label is given to projects on the new version of projects (beta). An owner reviewing costs by project tags, the beta feature for labeling projects with an organization's codes, will meet this label in the Spend by project section of Organization settings > Usage.